**Questions about limits on Claude API telemetry destinations**

A telemetry destination is an OpenTelemetry endpoint that an organization registers with `POST /v1/organizations/telemetry_destinations`.

*How many destinations can one organization have?*
Ten at most. Each starts in state `enabled`, and disabling one doesn't free a slot, because disabled destinations are counted in the 10.

*How many delivery headers can I register, and how large can they be?*
The `headers` map, whose entries are sent with each delivery, holds up to 20 headers. A name can have 128 characters, and no two names may differ only in case. A value must be printable ASCII, 4,096 characters or fewer, with no leading or trailing space. All names and values together must fit in 16,384 bytes.

*Why was my header name refused?*
It may be reserved. Examples are `host`, `cookie` and `user-agent`, plus names that begin with `content-`, `proxy-`, `x-forwarded-` or `anthropic-`. Swapping in an underscore doesn't help: the check treats `_` as `-`, so `user_agent` is rejected too.

*Is there a limit on content per span?*
`traces.max_content_bytes` sets the most bytes of content in one exported span, from 1 up to the Claude API's maximum. With `null`, only that maximum applies. A value above it returns an error that states the maximum.

*Can every organization export message content?*
No. Setting `traces.content_mode` to `"content"` adds message and tool content to the span metadata, but an organization with a data-handling restriction, such as under HIPAA, can't select it. The API sends such an organization's destinations only metadata, including any destination already set to `content`.